**If our Claude Enterprise allowlist blocks someone on their phone, are they shut out of Claude entirely?**

No, they lose access only to your organization. A user blocked by the Claude Enterprise IP allowlist (beta) is still able to sign in, and can keep using a personal account or any other organization they belong to.

Remote staff are the ones likely to hit the block. A phone on mobile data, a home Wi-Fi connection, or a laptop that is off the VPN can't reach your organization in the covered apps. The block lasts until the device connects through a network whose IP range is on the list.